`to.model` on the last `fallback` block is where a streaming client reads the answering model under server-side fallback, the Claude API beta that retries refused requests on another model. The `message_start` event can be misleading here. When a fallback happens partway through a stream, `message_start` has already gone out naming the requested model.